### Input and output of a policy executable

Anyone writing a program that computes managed settings for Claude Code works within a small contract. The command line is empty, so the program can't expect flags or positional arguments, but its environment includes `CLAUDE_CODE_VERSION`. The result goes to stdout as a JSON envelope no larger than 1 MiB. This is how Claude Code calls the executable that an administrator configures in the `policyHelper` managed setting.